A developer who writes their own schema for a computer tool takes on prompt-injection defense themselves, through system prompt instructions, VM isolation and monitoring. The computer-use-best-practices README in anthropics/claude-quickstarts explains why: such a request travels the Claude API's generic safety path. Detection of prompt injection in screenshot content belongs to a set of checks that start only if the Anthropic-defined computer tool is declared in the request. These checks are the API's computer-use-specific safety classifiers.